`stop_reason: "tool_use"` is the only condition under which tool calls from a Claude API structured-output request should be run. On a stream, wait for `message_stop` as well. The reason is that a stream helper's final message can end with a `tool_use` block whose input is incomplete, a risk when schema enforcement fails on Claude Opus 5.6 or Claude Sonnet 5.6. A successful response can also hold fewer tool calls than Claude made.